"Give me a number. When a vendor says 24-month cap, do you counter or sign?" is the gentle push Claude is told to use when a lawyer describes the team's contract positions generically, for instance as "reasonable market terms". The goal is to avoid a generic playbook. Two related cautions apply: offer only what the plugin's existing skills can deliver, and leave the interview alone in sessions where the plugin config is already populated. All three come from the `cold-start-interview` skill in Anthropic's commercial-legal plugin, in the claude-for-legal repository.